**Append-only history for hand-built conversations**

Editing an earlier message, rebuilding `system` or `tools`, or compacting on the client between requests makes later thinking blocks invalid on Claude Fable 5.2. Applications that assemble their own `messages` array for the Messages API should therefore only add to the end of the history. During a migration from Claude Opus 5, run such code as a test against `claude-fable-5-2` before relying on it. The entries to resolve are named `prefix_binding_mismatch`, and each one needs a fix.